**Q: The agent started a workflow and it went straight to "paused" without doing any work. Is that a bug?** I'm on Claude Managed Agents and expected every run to begin by running.

**A:** It's expected if the session had already reached its budget. In Claude Managed Agents (beta), a workflow run, meaning one execution of a program the agent wrote to coordinate other agents, is running, idle, or ended. It starts running normally, but it starts idle when the agent launches it after the budget is reached. Idle means paused. A running run also goes idle when it hits the budget, which is one example of a pause. Raise or remove the budget and the run runs again, unless an interrupt paused it as well.